**The shape of "Building with the Claude API"**

Claude Academy offers a course named "Building with the Claude API". Its outline has nine teaching modules, which take up these subjects in order: accessing Claude with the API, prompt evaluation, prompt engineering techniques, tool use, RAG (Retrieval Augmented Generation) and agentic search, features of Claude, the Model Context Protocol (MCP), Anthropic apps, and agents and workflows. Evaluation comes before prompt engineering, so a learner who follows the outline studies how prompts are evaluated and only then studies techniques for writing them.

Two modules show how wide the range is. The third, "Prompt engineering techniques", is about the wording of prompts. It opens with a lesson called "Prompt engineering" and then teaches four techniques: being clear and direct, being specific, giving a prompt structure with XML tags, and providing examples. The eighth, "Anthropic apps - Claude Code and computer use", turns to Anthropic's own applications. After an opening lesson titled "Anthropic apps", it covers setting up Claude Code, shows Claude Code in action, and finishes with enhancements that use MCP servers.

Assessment is spread through the course. There are 8 quizzes in total, and that count includes the final assessment that follows the last teaching module. The prompt engineering module closes with one of these quizzes, while the Anthropic apps module has no quiz of its own. A completion badge is the last item in the course, listed after the final assessment.